# Reading a diff between the API and the bucket

Some organizations see each Safety Case (an item Anthropic sends for investigation and response) in two places. One is the Safety Cases API, in beta as part of the Compliance API. The other is a Safety Case file, which Anthropic can write to a bucket in the organization's own cloud account and which is another way to read and respond. The files use the API's field names, yet a field-by-field comparison of the same Safety Case still reports mismatches. These are the expected ones.

**Keys on one side only.** `type` and `organization_id` appear only in the API. `schema_version`, `transcripts[].object_key`, and `derived_data_object_keys` appear only in the file.

**A `null` against a missing key.** The API reports `transcripts[].user_profile_id` as `null` for two reasons: there's no such value, or the message is more than 28 days old. The file omits the key if there's none.

**A reason against `null`.** Once a Safety Case is closed, the API always supplies `status.reason`. The file's `status.reason` can be `null`.

**Timestamps that don't match.** API times include fractions of a second, as in `2026-11-23T18:42:07.106255Z`. File times are whole seconds, and the file's `created_at` can be slightly earlier. An exact string comparison will therefore flag differences that are normal.

**Different `updated_at` values.** In the API, `updated_at` also moves when a Safety Notice (a message from Anthropic) names the Safety Case. In the file, it moves only when Anthropic writes the file.

A comparison script can exclude the one-sided keys, allow for the `null` cases, and match records on `id` instead of on times.